**Post-incident write-up: the nightly Security posture job that returned 400**

*Summary.* A nightly job calls the Compliance API's Security posture endpoint, which reports how an organization's security controls stand. After a change meant to shrink the payload, every call failed with 400.

*Cause.* The change appended a query string to the URL, hoping to fetch only the single sign-on control. The endpoint accepts no query parameters, and any parameter at all produces a 400.

*False starts.* The team first suspected the `anthropic-version` header, since omitting it also yields 400, but the header was present. The organization ID was ruled out because a bad one produces 404. That code appears whenever `organization_id` is something other than the `uuid` of a linked organization as returned by List organizations. A proposal to move the control name into the path was dropped too: there are no subresources, neither for one control nor for a summary.

*Fix.* The job went back to the plain request:

```bash
curl --fail-with-body -sS \
  "https://api.anthropic.com/v1/compliance/organizations/$ORG_UUID/security_posture" \
  -H "x-api-key: $ANTHROPIC_COMPLIANCE_ACCESS_KEY" \
  -H "anthropic-version: 2026-10-21"
```

It now picks the `sso_enabled` entry out of the `controls` array after the response arrives. The whole result comes in one unpaginated response and `controls` always has at least one entry, so the unused paging loop was deleted.

*Follow-up.* Someone asked whether a single call could cover all six linked organizations. It cannot, because each `GET` reads exactly one organization. The job uses a Compliance Access Key issued for the parent organization, which may name any linked organization, and it makes six calls. A key issued for one organization would be limited to naming that organization.